An epidemiologist at a drug company waits weeks whenever he asks a question that depends on outside patient records and insurance claims. He wants to know how much faster another company has made this kind of work.

Anthropic's case study "Speeding up new medicine discovery" reports a figure for Bristol Myers Squibb (BMS). BMS subscribes to 30 to 40 external medical records and claims databases, and the case study says Claude worked across them. The time to generate an answer to a real-world data question, also called a real-world evidence question, fell from up to two months to five minutes or less. The results summary shows this as "~2 mo → ~5 min." The earlier figure in the text is an upper bound, "up to two months," and the numbers are the case study's report for BMS.